**Q: My plugin declares an MCP server called `db`. I set my hook's matcher to `db` and it never triggers. What should the matcher be?**

A matcher containing only the server name never fires. In Claude Code, a tool that comes from a plugin's own MCP server has the name `mcp__plugin_<plugin>_<server>__<tool>`, and the matcher needs that full name.

For a plugin called `my-plugin` whose `db` server offers a `query` tool, the name is `mcp__plugin_my-plugin_db__query`:

```json
"matcher": "mcp__plugin_my-plugin_db__query"
```

Watch the underscores. There are two after `mcp`, one between `plugin`, the plugin name, and the server name, and two before the tool name.